The 200 sessions that chose last keep their own backdrop choice, saved by session id, in Anthropic's Theme examples plugin for Claude Code desktop. A project's theme name is saved separately, keyed by the path of the project folder; a session in a linked git worktree uses the path of the matching folder in the repository's main working tree. The plugin also remembers when the fireworks show triggered by Claude saying "merged" has been turned off.